**Q: Kickoff checklist for Inference hooks in Claude Enterprise? Keep it short.**

Two items. The first is a person: whoever does the setup in claude.ai needs the `organization:manage` permission. The **Owner** and **Primary owner** roles carry it, and the **Admin** role does not.

The second is your AI security server, the service that receives verdict requests and answers allow or deny before Claude processes a checked item. Its endpoint has to meet all of these conditions:

- The URL starts with `https://` and uses port 443.
- The host is publicly routable.
- The endpoint is reachable without redirects.

Reverse-tunnel hosts such as ngrok don't qualify, because Anthropic's network policy blocks them. Host the server on a domain you control.